# How to Find the Zoom Classic Scope for a Device Task

The partner-built Zoom plugin for Claude (anthropics/knowledge-work-plugins) documents Zoom's classic OAuth scopes, the named permissions that are each associated with particular APIs. Device work is split over two groups in that reference, called Device and Devices (H323).

1. **Identify the group.** APIs that name an H.323/SIP device belong to scopes starting with `h323`. The other device APIs belong to scopes starting with `device`.

2. **To look up devices, check `device:read:admin`.** Its description reads "Manage device", although every associated API is a Get or a List: List devices, Get device detail, Get Zoom Phone Appliance settings by user ID, Get ZPA version info and Get ZDM group info.

3. **To alter devices, check `device:write:admin`.** Described as "View and manage device", it repeats List devices and Get device detail. It then adds Add new device, Change device, Delete device, Assign a device to a user or commonarea, Assign a device to a group, Change device association, Upgrade ZPA firmware or app, and Delete ZPA device by vendor and mac address.

4. **To list H.323 devices across all users, check `h323:read:admin`.** Its single API is List all H.323/SIP devices.

5. **To create, update or delete them, check `h323:write:admin`.** It views and manages all users' H.323 devices through the Create, Update and Delete a H.323/SIP device APIs. The List API is not among its associated APIs.

6. **For a sub account's H.323 devices, check `h323:master`.** It carries all four APIs: List, Create, Update and Delete.